On the morning of a demo, Hannah opens her team's new polling app inside the Zoom client and sees an empty panel. No message appears, and the same page loads fine in her ordinary browser. She has nothing to search for.

The Zoom Apps architecture guide in the Zoom plugin's zoom-apps-sdk skill describes this symptom. A Zoom App is a web application shown in the Zoom client's embedded browser, and the client will only load URLs from domains in the app's domain allowlist. Without that allowlist configured, the embedded browser shows a blank panel with no error.

Hannah should therefore check the allowlist at Marketplace -> Your App -> Feature -> Zoom App -> Add Allow List, and confirm that her app's domain is on it, along with any CDN domains and API domains that the frontend calls directly.